**Field guide: per-message effort coverage, sorted by Claude model family**

Per-message effort is the beta Messages API feature that changes the effort level mid-conversation through a `system` message carrying `output_config.effort`. Every model below has it on four platforms: the Claude API, Claude Models on Google Cloud (Anthropic managed), Claude Models on Google Cloud (Google managed) and Microsoft Foundry (hosted on Anthropic). The differences appear on the other four: Amazon Bedrock, Amazon Bedrock (`bedrock-runtime`), Claude Platform on AWS and Microsoft Foundry (hosted on Azure).

**Opus**
- Claude Opus 5.5 is on all four of those lists, and no other model has complete coverage.
- Claude Opus 5.6 adds `bedrock-runtime` and Claude Platform on AWS. It is absent from the other Amazon Bedrock list and from Azure-hosted Foundry.
- Claude Opus 5 adds Claude Platform on AWS and Azure-hosted Foundry, but neither Bedrock offering. Claude Sonnet 5.5 and Claude Haiku 5.5 follow this same pattern.

**Fable**
- Claude Fable 5.2 matches Claude Opus 5.6 exactly: it has `bedrock-runtime` and Claude Platform on AWS, and lacks the other Bedrock list and Azure-hosted Foundry.
- Claude Fable 5.1 reaches further than 5.2. Its one gap is Microsoft Foundry (hosted on Azure).

**Mythos**
- Claude Mythos 5.1 adds Amazon Bedrock and nothing else.
- Claude Mythos 5.2 adds Amazon Bedrock (`bedrock-runtime`) and nothing else.
- Claude Platform on AWS and Azure-hosted Foundry list neither Mythos version.